**Can one TRES Finance rollup rule cover all my USDC across chains?**

Not when that USDC sits under several asset keys. The tres-rollup-rules skill in the TRES Finance plugin for Claude Code distinguishes an asset class from an asset key. A class such as USDC can span many asset keys and chains, but each rollup rule, which consolidates repetitive sub-transactions into one entry per interval, targets only one key. You can still scope the skill's analysis by class, asking for "just stablecoins" or "ETH", for example. The rules that come out of the analysis are each tied to a single asset key, alongside a wallet, a platform and a direction.